**Q: Can I pick the permission mode Claude Code opens in for the whole team? And get rid of auto mode?**

Both are possible through Claude Code managed settings, the organization-level policy that administrators deploy to developer machines.

Set `permissions.defaultMode` to choose the permission mode that your developers' terminal sessions start in. Your choice is used instead of the built-in starting permission mode. To remove auto mode, use `permissions.disableAutoMode`.

The `defaultMode` behavior described here is for terminal sessions. The VS Code extension has its own conditions for when it reads a `defaultMode` you set, so check that surface separately if your developers work there.